Each month a bookkeeper reformats budget workbooks by hand so that they match. She would like to know what written spreadsheet styling rules for Claude look like.

The applying-brand-guidelines example skill in claude-cookbooks, a package of instructions built around the sample company Acme Corporation, includes a set for Excel. It tells Claude to put headers in row 1, in bold white text on Acme Blue (#0066CC), the brand's primary blue. Subheaders are bold Acme Navy, and data cells are regular Acme Navy. Borders are thin and Neutral Gray. Alternating rows are light gray (#F8F9FA), and the skill gives readability as the reason.

Charts have their own defaults. The primary series is Acme Blue, the secondary series is Success Green, and gridlines are Neutral Gray at 0.5pt. The skill allows no 3D effects or gradients in Excel charts.